**Our Claude Code managed settings use `allowedMarketplaces`, but some older laptops act as if there's no restriction. Is that key a typo?**

It's a valid key, but it is an alias. In Claude Code managed settings, `allowedMarketplaces` is another spelling of `strictKnownMarketplaces`, the allowlist of plugin marketplace sources. Likewise, `additionalMarketplaces` is another spelling of `extraKnownMarketplaces`, the key that registers a marketplace on each machine.

Only Claude Code v2.1.232 or later understands the aliases. Earlier clients ignore them, which would explain your older laptops. When a fleet with mixed versions reads the file, write the canonical names `strictKnownMarketplaces` and `extraKnownMarketplaces`. If one file contains both spellings of a key, the value under the canonical name is the one that applies.